**Q: I close the books every month and spend ages on TRES reconciliations. What would tres-report-analyzer actually look at in those?**

The tres-report-analyzer skill in the TRES Finance plugin for Claude Code treats three TRES reports as reconciliation reports: Ledger Reconciliation, Asset Roll Forward and Cost Basis Roll Forward. For these it examines four things. It goes through the check columns and counts how many pass versus fail. It finds which assets or wallets have the largest discrepancies. It works out the total slippage or gap amount. Finally, it looks for patterns, such as the same wallet, the same asset or the same platform turning up repeatedly.